On his office laptop, a data analyst asks Claude to fetch a tutorial from Anthropic's learning site and gets a connection error. He can't tell whether the service is down or his own setup is at fault.

A quick browser test of the Claude Academy connector settles it. The endpoint is exactly `https://academy.claude.com/mcp`, and a trailing slash is fine. Opened in a browser, it should display a short JSON configuration. If that appears, the server is up and the trouble is on the client side. In a Claude chat, he checks that the connector is enabled in the tools menu; in Claude Code, he runs `/mcp`.

Should his company network block academy.claude.com, the fix belongs to his IT team, whom he needs to ask to allow the domain.